# Admin Questions About Browser Controls in Claude Cowork

These answers apply to Team and Enterprise plans, where Claude Cowork can use either the built-in browser in the Claude Desktop app or the Claude in Chrome extension in a user's own Chrome browser.

**Can Claude see employees' logins through the built-in browser?**
Only if an employee chooses to import them. The built-in browser is separate from users' own browsers, so their logins aren't visible to Claude otherwise.

**Does one option have more safety layers than the other?**
Both run the same ones. Claude shows a per-site permission prompt before acting on a new site, a blocklist covers high-risk sites, and every action goes through safety checks.

**Where is Claude in Chrome configured?**
It has its own page, Organization settings > Claude in Chrome, and is managed separately from the built-in browser. Team plans have it on by default, while Enterprise plans have it off by default.

**When do our site allowlists and blocklists take effect?**
Lists configured in Organization settings > Claude in Chrome apply when Claude works in the extension.

**If we turn off the Built-in browser setting, is all browsing disabled?**
No. Users lose the ability to open the built-in browser, and Claude can no longer use it. Claude in Chrome is untouched by that setting, and so is the browser in Claude Code. On a Team plan, where Claude in Chrome is on by default, stopping the extension takes a separate change on its own settings page.